A developer who wants to view self-hosted Claude Managed Agents sessions in a browser has to get past a sign-in step, because the server's console needs single sign-on. On the Compose stack, a restart with a second Compose file brings in a mock provider for this:

```bash
export COMPOSE_FILE=docker-compose.yml:docker-compose.oidc.yml
docker compose up --build -d
```

Two conditions apply. Port 8080 must be available, and the data must be throwaway, as the mock hands an administrator's token to whoever reaches it. The added file is `docker-compose.oidc.yml`.